**Q: I'm new to Zoom's APIs. In Quality Management, how do I get a list of the evaluations that were done automatically?**

Send a GET request to `/qm/automated_evaluations`. The Zoom Quality Management API summarizes this operation as "List automated evaluations," and its operation ID, the name that identifies it in the OpenAPI document, is `ListAutomatedEvaluations`. With the base URL, the request is:

```
GET https://api.zoom.us/v2/qm/automated_evaluations
```

The Zoom plugin's quality-management.md reference, in Anthropic's knowledge-work-plugins repository, files this operation under the Evaluations tag. It is a different operation from `GET /qm/evaluation`, whose summary is simply "List evaluations."